Halfway through a long refactoring session in Claude Code, Viktor changes which instruction files should be loaded. He asks when the change takes hold, and what happens if he mistyped the value in his settings file.

The option is `instructionFiles`, which belongs to the built-in agents-md plugin that reads `AGENTS.md` as project instructions. Changing it reloads the plugin's module, and the next context the engine builds carries the new mode's files. That next context comes with the next turn after the reload, a new conversation, `/clear` or a compaction.

The allowed values are `claude-md`, `claude-md-or-agents-md`, `claude-md-and-agents-md` and `managed-only`. A hand-typed value outside the four is reported once in the transcript and reads as the default, `claude-md-or-agents-md`. A typo in `claude-md` would therefore leave Viktor in a mode that loads `AGENTS.md` for projects with no instruction files of their own.